A development team may want to understand a complex code change quickly, see its architectural implications, and catch errors and bugs early with suggestions for improvement. Clear summaries, impact assessments and early detection serve those needs. Real-time reviews add contextual feedback while development is under way, and unified quality assurance brings linting (automated style and error checks) together with security tools. Anthropic's case study lists all of these as capabilities that CodeRabbit delivers using Claude.